**Our team uses Claude Data and we've started keeping trackers in Claude Sheets. I heard Claude Data can now see what's in those sheets. True?**

That's true. Anthropic stated that Claude Data can now read data in Claude Sheets, and it announced this capability in the same Claude changelog entry that declared Claude Sheets generally available. Claude Sheets is the feature where you ask Claude in any chat for a tracker, budget or model and get a spreadsheet with tabs and formulas. The capability as announced is reading: Claude Data can read the data held in those sheets.